Suppose an engineer whose team calls Claude through Claude Platform on AWS (the offering that Anthropic operates and customers access with an AWS account) wants a list of the team's workspaces and a look at recent usage and cost. The engineer starts in the AWS Console, because that is the sign-in route for these customers. All three views, covering workspaces, usage, and cost, are in the Claude Console at platform.claude.com.